**Installing or updating a plugin on a device that lacks Cowork**

A device where Cowork isn't available can still install and update plugins in a third-party (3P) deployment of Claude Desktop. The user works from the Cowork tab or the Code tab, and the plugins come from marketplaces an administrator has configured. This ability was introduced on 2026-09-02, when v1.44121.1 extended admin-configured marketplace installs and updates to such devices.